In a desktop app for screenwriters, dialogue suggestions come from Claude Fable 5.1. The app uses client-side fallback: when Claude Fable 5.1 declines a request, the move to another model is handled on the client instead of by the Claude API. During a thriller scene, a request is refused and Claude Opus 4.8 answers. The developer has read about sticky routing and goes looking for it, expecting that it explains where the writer's next prompt will go.

Sticky routing is the wrong place to look, since it serves server-side fallback. For client-side fallback, the piece that matters is fallback state. Client-side fallback uses its fallback state to keep a conversation's later turns on the model that answered the refused request. In the thriller scene, that state holds the writer's follow-up prompts on Claude Opus 4.8, which matches Claude Platform's guidance to continue with the answering model.